**"Control plane" and "data plane" keep coming up around Claude Managed Agents. What do they mean for my Ruby service?**

They name two jobs with two owners in the recommended setup. The control plane is creating and updating agents and environments. It belongs to the `ant` CLI: you keep the definitions as version-controlled files and sync them with `ant apply`.

The data plane is running sessions, and that part is your application's. Your Ruby service holds the stored agent ID and passes it to `client.beta.sessions.create` each time it needs a session.

So when an agent's definition has to change, edit the file and run `ant apply`. When a user request needs work done, start a session from code. The SDK's `client.beta.agents.create` remains available for when you must provision programmatically.